During a load test, a QA engineer's sandboxed script opens hundreds of connections in parallel, and past a certain point new ones are turned away with a `503`.

That ceiling belongs to `tlsTerminate` in Anthropic Sandbox Runtime (srt), the mode in which the proxy decrypts HTTPS tunnels. At most `maxTunnels` tunnels are terminated at once, 256 by default. Past that number, a CONNECT is answered `503` with the header `X-Proxy-Error: too-many-tunnels`, whether or not the tunnel would have carried TLS. A second limit applies to slow starters: each tunnel must finish its TLS handshake within `handshakeTimeoutMs` of its CONNECT, 10 s by default, and one that has not is closed.